**Getting Claude Code telemetry to your own collectors**

An administrator who wants Claude Code usage data in the organization's OpenTelemetry collectors can have the Claude apps gateway relay it. Each collector becomes one list entry with its address, any headers it expects, and optionally the signals it should receive. Write the address without a signal path like `/v1/metrics`, since the gateway adds that part. The list lives under `telemetry.forward_to` in `gateway.yaml`, and it can hold several destinations:

```yaml
telemetry:
  forward_to:
    - url: https://otel-collector.internal.example.com
      headers:
        Authorization: ${OTLP_TOKEN}
    - url: https://otlp.vendor.example.com
      headers:
        api-key: ${VENDOR_API_KEY}
```